Claude's personalization features number three: Instructions for Claude, project instructions and skills. Instructions for Claude are account-wide, so they reach every conversation on the account. Project instructions are limited to a single project and the chats inside it. Skills add behaviors or capabilities to conversations. Each of the three serves its own purpose in helping Claude understand what a user needs and meet those needs.